**I'm porting a tool to MCP TypeScript SDK v2. I assume `inputSchema: { q: z.string() }` carries over unchanged?**

It doesn't. That form, a plain object of Zod fields called a raw shape, is the v1 style, and v2 wraps the fields in `z.object`. The Zod version and import change as well, according to the SDK v2 guide in the mcp-builder skill of Anthropic's anthropics/skills repository.

In v1, with `zod ^3`:

```typescript
import { z } from "zod";
// inputSchema: { q: z.string() }
```

In v2, with `zod ^4.2.0`:

```typescript
import * as z from "zod/v4";
// inputSchema: z.object({ q: z.string() })
```

So a port involves three edits: raise `zod` to `^4.2.0`, import it from `zod/v4`, and wrap each raw shape in `z.object`.